A ski-resort information kiosk loses Wi-Fi for a few seconds while its agent is describing which lifts suit beginners. The screen is left holding half a sentence, and the developer's workaround is to send the guest's question a second time.

Resending is unnecessary, because Claude Managed Agents has a reconnect procedure for a dropped stream. The half sentence came from event deltas (beta, header `managed-agents-2026-04-01`), which are live previews and are not replayed. The finished answer is a buffered `agent.message` event, and that can be recovered in two steps:

1. Reopen the stream: `GET /v1/sessions/{session_id}/events/stream`.
2. List the event history: `GET /v1/sessions/{session_id}/events`.

The history includes any buffered events emitted while the kiosk was offline, among them the `agent.message` that the preview was waiting for. It does not include the deltas. The kiosk replaces its half sentence with that message's full content instead of trying to resume the typing.